`run_tests` is the tool called in this valid Claude Messages API `messages` array, which ends with a mid-conversation system message (an entry with `role: "system"`, on a supported model such as Claude Opus 5.6). The order is the user's request, the assistant's `tool_use`, the `user` turn with the matching `tool_result`, and finally the system entry. On Claude Sonnet 5.5 and Claude Haiku 5.5, the user's own words go in a `text` block after the last `tool_result` instead.

```json
[
  { "role": "user", "content": "Run the test suite and fix any failures." },
  {
    "role": "assistant",
    "content": [{ "type": "tool_use", "id": "toolu_01", "name": "run_tests", "input": {} }]
  },
  {
    "role": "user",
    "content": [
      { "type": "tool_result", "tool_use_id": "toolu_01", "content": "12 passed, 0 failed" }
    ]
  },
  {
    "role": "system",
    "content": "The user sent the following message while you were working: also update the changelog before you finish."
  }
]
```